A solutions consultant named Tobias fields questions from clients all week. One client asks what an Infobip product does, another wants the steps for setting it up, and a third asks what changed in a recent release. Tobias needs quick answers that he can trace back to the vendor's own pages.

The Infobip Documentation plugin on the Claude marketplace covers these kinds of material. It lets users find, browse and reference four things directly from Claude: Infobip product documentation, API guides, setup instructions and release notes. Its listing describes it as "Useful for answering product, technical, and implementation questions fast."

For Tobias, the question about what a product does points to the product documentation, the setup question points to the setup instructions, and the question about changes points to the release notes. A developer's technical question would lead him to the API guides.